**A 33 millisecond pause for roughly 30 FPS**

Thirty-three milliseconds of sleep after each frame yields about 30 frames per second in the Zoom plugin's virtual camera sample for the Linux Video SDK, published in Anthropic's knowledge-work-plugins repository. Each pass of the loop makes this call on the `IZoomVideoSDKVideoSender` pointer:

```cpp
sender_->sendVideoFrame(yBuffer, uBuffer, vBuffer, width, height, 0, rotation);
```

The loop condition is `sending_`, which `onStopSend` sets to false. When `onUninitialized` runs, `sender_` becomes `nullptr`. The method of `VirtualCamera` that contains the paced loop is `onStartSend`.